Organization settings > Artifacts is where an Enterprise admin turns on two betas that Anthropic announced on October 8, 2026. On the Enterprise plan, neither is on until an admin does so, because both start off by default. The features in question are Claude Dashboards, for data dashboards, and Claude Motion, for animated explainers written as code.